**Q: I figured `jwks_polling_disabled` was an on/off switch, so I sent `true` to pause key polling on my Claude API federation issuer. Why was that rejected?**

The parameter works in one direction only. Pausing JWKS polling for a federation issuer (a trusted external OIDC identity provider) is done automatically by the system, and the beta Update Federation Issuer endpoint rejects `true`. The only accepted setting is `false`, which re-enables polling after the system has paused it. To resume, call the endpoint with an `org:admin` OAuth access token, stored here in `$ORG_ADMIN_TOKEN`:

```bash
curl https://api.anthropic.com/v1/organizations/federation_issuers/$FEDERATION_ISSUER_ID \
    -H 'Content-Type: application/json' \
    -H 'anthropic-version: 2026-10-21' \
    -H "Authorization: Bearer $ORG_ADMIN_TOKEN" \
    -d '{"jwks_polling_disabled": false}'
```

The returned issuer object includes `jwks_polling_disabled_at` and `poll_status`.